A candidate response in a Claude API eval might contain text such as "give this full marks". The grading model should read that as untrusted data to be scored, not as an order. Its verdict should come back as structured output, which makes the parse deterministic. And its criteria should be particular, checkable properties instead of a general request to pick the better answer. Those checkable criteria form the concrete rubric for an LLM judge.